**Entra app registration settings for Claude for Outlook**

App registrations, in the Microsoft Entra admin center, is where an organization creates its own application for the Claude for Outlook add-in to use instead of Anthropic's. Start a new registration there and choose "Accounts in this organizational directory only". Then open Authentication and add a Single-page application platform with this redirect URI:

```
brk-multihub://pivot.claude.ai
```

In Advanced settings, set "Allow public client flows" to Yes. Microsoft Graph permissions and the manifest's client ID are configured in later steps.